Lucía maintains a booking product that has a web front end and an iPhone app. After each change from an AI assistant, she reads the edits in one tool, reloads the site in another, checks the pull request in a third, and taps through the iPhone build by hand.

A session in the Code tab of Claude Desktop brings these checks into one place. She can review Claude's diffs and comment on them, then watch the resulting PR as it goes through CI. For the web front end, the Browser pane previews her running app while Claude verifies its own changes, and she can open external sites alongside it. For the iPhone app, the iOS Simulator pane lets her watch Claude run and test her iOS app.